The types file of the Canopy build plan, `shared/src/types.ts` (from the archived repository anthropics/riv2025-long-horizon-coding-agent-demo), exports its Zod-derived types in seven groups. Common: `IssueType`, `Priority`, `SprintStatus`, `StatusCategory`, `Pagination` and `ErrorResponse`. Project: `CreateProject`, `UpdateProject` and `Project`. Issue: `CreateIssue`, `UpdateIssue`, `Issue` and `BulkUpdateIssues`. Sprint: `CreateSprint`, `UpdateSprint` and `Sprint`. Board: `BoardColumn`, `Board` and `UpdateBoard`. Comment: `CreateComment` and `Comment`. Search: `SearchQuery` and `SearchResult`. Each one follows the same form:

```typescript
export type BoardColumn = z.infer<typeof schemas.BoardColumnSchema>;
export type SearchResult = z.infer<typeof schemas.SearchResultSchema>;
```